A game studio licenses a Claude-powered dialogue engine to other studios and has records identifying each one for request attribution. It is moving some traffic to Google Cloud and some to AWS, and the lead developer wonders whether the kind of record it chose will be refused there.

Those records are user profiles, and their IDs tie requests to end customers. User profiles come in two access types: `application` and `passthrough`. On Amazon Bedrock and on Claude Models on Google Cloud (Google managed), either access type works, so neither platform forces the studio toward one value.

Other setup steps still apply. On both platforms the profiles are created in an Anthropic organization on another platform, usually the Claude API. Each AWS account or Google Cloud project that sends user profile IDs has to be linked first.